How much did the "expert review" step cost on each job? A developer selling an automated test-writing service needs that number to price a premium tier. His estimate multiplies all of a session's tokens by the main model's rates, and it doesn't match the bill.

His Claude Managed Agents (beta) agent runs on `claude-sonnet-5-6` and consults `claude-opus-5-6` as its advisor, a model that the primary thread can ask for guidance mid-turn. Consultations are billed at the advisor model's rates, here those of Claude Opus 5.6, so one flat rate gives the wrong total.

The consultation tokens appear in two places: the advisor thread's usage and the session's totals. To isolate them, he reads usage from the threads whose `agent` is `{"type": "advisor", "model": ...}`. Adding that usage on top of the session totals would count it twice.